Aisha pasted her container host's addresses into a network test for her Claude Code self-hosted runners, and it stopped with a message that begins `Set NODE: fix fe80::1`.

She is running `egress-check.sh`, the egress check script for runners behind the self-hosted Agent Proxy, which is in public beta. Its `NODE` value holds the addresses of the node or host under a pod or container, followed by an open port, and the script checks that they are blocked.

Each `fe80::` address in `NODE` must end with `%` and the interface name of the pod or container:

```bash
NODE='10.0.0.5 fd00::5 fe80::1%eth0 10250'
```

Only `fe80::` addresses take this suffix, so `fd00::5%eth0` is rejected too. The interface must exist where the script runs, so Aisha uses the name seen inside the container. Any of these mistakes makes the script exit with status 2.